**Why no script shows up in a Managed Agents event stream**

A developer watching a Claude Managed Agents session may see ordinary tool call events without ever seeing the code that issued those calls. That is expected when the session was created with async tools enabled. The calls come from scripts that the agent authored and that run on Anthropic's servers. No event type exposes a script, so what a client observes is the normal set of events for every call that actually runs.